Some product pages fetched by a price-comparison agent are tiny and others are enormous. The developer gave `claude-opus-5-6` a token allowance and notices that Claude finishes sooner after reading the big pages, even though it wrote very little itself.

Tool output explains it. The allowance is a task budget (`task_budget` in `output_config`, beta header `task-budgets-2026-03-13`), an advisory countdown across the agentic loop. When the client resends history with a message like this one appended, the older messages are not counted again, but the tool result is new content and does count:

```json
{
  "role": "user",
  "content": [
    { "type": "tool_result", "tool_use_id": "toolu_01", "content": "<product page text>" }
  ]
}
```

Whatever Claude generates next, whether thinking, another tool call or text, also counts. The developer should include the expected size of fetched pages when choosing `total`, in addition to Claude's own output.